Cohort analysis is "the single most important view for revenue quality" according to the `unit-economics` skill in Anthropic's private-equity plugin (anthropics/financial-services), and the skill tells Claude to push for this data. Claude builds a matrix with one row per annual cohort and one column per year since acquisition, starting at Year 0. The matrix is shown in absolute dollars and as an indexed view in which Year 0 = 100%. The skill also says to always ask for raw customer-level data if available, because aggregate metrics can hide problems.